Developers who want to implement tool use successfully in their workflows with Claude can turn to a six-lesson course from Anthropic. By Anthropic's own description, the material is comprehensive and covers everything needed for that goal. The lessons are published on GitHub, in the anthropics/courses repository, where the folder named `tool_use` contains this course, Anthropic's tool use tutorial.